The `registration_pending` error, delivered with status `503` by `POST /v1/organizations/plugins`, describes a half-finished create in the Plugins API for Claude Enterprise organizations. The plugin was created, but its registration did not complete. Do not send the create request a second time. Read the plugin's ID from `details.plugin_id` in the error, then upload the same files as a version of that plugin. New versions are uploaded with `POST /v1/organizations/plugins/{plugin_id}/versions`.